**Budget question: is going from a Sonnet model to Claude Opus 5.6 a price increase on output only, or on input too?**

On both. Claude Opus 5.6 has higher input prices and higher output prices than Claude Sonnet 5.6, Claude Sonnet 5.5 and Claude Sonnet 5. An estimate that adjusts only the output side will miss part of the difference.

The comparison runs differently for teams coming from Opus models. Claude Opus 5.6 is priced the same as Claude Opus 5.5, and it costs less per token than Claude Opus 5, 4.8, 4.7, 4.6, 4.5 and 4.1. A colleague's report of lower token prices after an Opus upgrade does not apply to a move from these Sonnet models.